Every Monday, Farah expects an automatic pipeline summary from Claude before her sales meeting. Since her company's Team plan moved to the combined chat and Cowork interface, one run sat waiting for her, and another finished without data from a connected app.

This is how scheduled tasks can behave under the unified Claude experience (Chat and Cowork unified). Scheduled tasks in the cloud may wait for approval, or finish without using tools that are set to Always ask. That policy was previously named Needs approval, so Farah may remember it under the older label.

Running the task locally doesn't avoid the behavior. Scheduled tasks on a member's computer do the same once Claude Desktop is up to date, with Claude Code routines as the exception. Farah can ask an owner whether the tool is on Always ask in Organization settings > Connectors.